A studio that already launched a screenwriting assistant is preparing a second product, a storyboard generator. Its homepage is on one company domain and its sign-in callback is on another. The developer has blocked out two days for DNS changes and is considering moving the callback.

Neither may be necessary. When a Linked billing app (Claude Platform OAuth beta) is published, the Claude Console takes account of domains that the organization has proven before. If those domains cover the homepage and every redirect URI that isn't local, publishing leaves out the **Prove your domain** step entirely. Local means `localhost`, `127.0.0.1`, or `[::1]`.

In that case, the redirect URIs are also free to be off the homepage's domain. If the studio proved both domains for its first app, and both addresses fall under them, the callback can stay where it is.